A laptop that is off the corporate network can't test OAuth sign-in for a tunneled MCP server in Claude Enterprise if the sign-in page exists only on that network. During sign-in, Claude calls the metadata, the token endpoint and any dynamic client registration endpoint, but the member's own browser loads the sign-in URL. That URL is the authorization server's authorization endpoint, and the test device must be able to reach it, either because it is public or because the device is on the same corporate network.